`tags.claude_project[cost_code]` used as the only group-by value gives one total for each value of the `cost_code` project tag, a label on a claude.ai project. This Python request to the Usage and Cost Analytics API (beta, Claude Enterprise) does that by leaving out `claude_project_id`:

```python
import anthropic

client = anthropic.Anthropic()

rows = client.beta.organization.analytics.cost.list(
    starting_at="2026-11-01T00:00:00Z",
    ending_at="2026-12-01T00:00:00Z",
    group_by=["tags.claude_project[cost_code]"],
    limit=1000,
)
```

Keeping `claude_project_id` and dropping the tag instead gives one total for each project. A project or project tag filter limits the report to the rows for one project or one code.